A managing director once received a valuation whose scenario switch did nothing and whose what-if grids were half empty, and he wants to know what gets checked before the next one arrives. The dcf-model skill in Anthropic's financial-services repository makes a structure check mandatory before a discounted cash flow (DCF) model is delivered. There must be Bear, Base and Bull scenario blocks with assumptions across the projection years. The case selector, the cell that picks the scenario, must work, with formulas that reference the correct blocks. The workbook has two sheets, DCF and WACC (weighted average cost of capital), and the sensitivity tables sit at the bottom of the DCF sheet, not on a separate one. Those tables must be fully populated with formulas. All hardcoded inputs need cell comments, and major sections need professional borders.